A detected Claude mark, whether a text watermark or a Content Credential (C2PA) on a file, indicates only that the content may have been generated or processed by Claude. It does not confirm full provenance. Claude may not be the original author, because people often use it to proofread, translate, summarize, or convert files whose ideas, text, or data came from elsewhere. The content may also have been modified, excerpted, or combined with other material after Claude handled it.